A manager may owe leadership a weekly or monthly update, or may want project tracker activity rewritten as a narrative that people can read. The need might instead be a green/yellow/red summary of project health, or a way to put risks and decisions in front of the stakeholders who must attend to them. Each of these is a stated use of status-report, a skill in Anthropic's Operations plugin.